**Q: Newbie here! I've got the Postiz plugin in Claude Code and I'm a bit lost. How do I get going, and do I need to memorize special syntax?**

Start by setting the `POSTIZ_API_KEY` environment variable. After that, you can use Postiz, the social media automation plugin, by giving Claude Code prompts in ordinary language, so memorized syntax isn't needed to begin. A simple first try is "List all my connected social media integrations", which asks for the accounts you have linked. For publishing, the plugin's claude.com marketplace listing suggests "Schedule a post to LinkedIn and X for tomorrow at 9am announcing our new feature". The order in the listing is the variable first, then the prompts.